# Code review: a script that exports workspace service accounts

A teammate submitted this shell script, meant to save every service account member of a workspace using the Claude API's List Service Account Workspace Members endpoint:

```bash
# ANTHROPIC_API_KEY is our Admin API key
curl "https://api.anthropic.com/v1/organizations/workspaces/$WORKSPACE_ID/service_accounts?limit=500" \
    -H 'anthropic-version: 2026-10-21' \
    -H "Authorization: Bearer $ANTHROPIC_API_KEY" > members.json
```

**Comment 1: wrong credential.** The URL and the bearer header have the right shape, but the comment gives away the problem. This endpoint does not accept Admin API keys. The variable must contain an OAuth access token with the `org:admin` scope.

**Comment 2: `limit=500` is out of range.** The `limit` parameter sets results per page and runs from a minimum of 1 to a maximum of 100, with 20 as the default. Change it to 100.

**Comment 3: one request is not a full export.** The response object has `data`, the array of `ServiceAccountWorkspaceMember` objects, and `next_page`, a string or null. The script has to keep requesting, passing each `next_page` value as `page`, until null comes back.

**Comment 4: no change needed.** The `anthropic-version` header is optional, and keeping it is fine.

Suggested revision, using `jq` to read the JSON:

```bash
# ANTHROPIC_API_KEY holds an org:admin OAuth access token
URL="https://api.anthropic.com/v1/organizations/workspaces/$WORKSPACE_ID/service_accounts"
PAGE=""
while :; do
  RESP=$(curl -sG "$URL" \
    --data-urlencode "limit=100" \
    ${PAGE:+--data-urlencode "page=$PAGE"} \
    -H 'anthropic-version: 2026-10-21' \
    -H "Authorization: Bearer $ANTHROPIC_API_KEY")
  echo "$RESP" | jq -c '.data[]'
  PAGE=$(echo "$RESP" | jq -r '.next_page // empty')
  [ -z "$PAGE" ] && break
done > members.jsonl
```